**We're cleaning up our prompts before moving a support chatbot from Claude Fable 5.1 to Claude Fable 5.2. A few lines tell the model to skip the reasoning and just reply. Keep them or cut them?**

Cut them. Claude Fable 5.1 usually obeys an instruction such as "answer directly without deliberating." In Anthropic's testing, that kind of line didn't stop Claude Fable 5.2 from thinking at `medium` effort and above, and the default effort is `high`.

The control to use is the effort parameter, which sets how deeply the model thinks. Delete the lines and lower the effort level. Switching thinking off isn't an alternative: adaptive thinking is always on for Claude Fable 5.2, and `thinking: {type: "disabled"}` returns a 400 error.